**`write:project_tags` on its own**

The `write:project_tags` scope, even when it is the only scope on a Claude Admin API key, does not hide a project's tags from that key. Every request that sets or removes tags responds with all of the project's tags, so the key sees them as a result of writing. This applies to the project tags beta.